**SSE `ping` events and Claude Code's streaming idle timeout**

The streaming idle timeout is the limit after which Claude Code aborts a streaming response if no bytes have reached it. During a long thinking pause, the upstream's server-sent event (SSE) `ping` events can be the only bytes on the stream. An LLM gateway that strips or buffers those pings can trip the timeout partway through a response. A gateway translating from an upstream that has no pings, such as Amazon Bedrock's binary event stream, has the same gap unless it emits its own `ping` events.